An export may request a PDF, PowerPoint deck, or Word document that a user attached to a claude.ai chat and receive text in place of the original file. This happens for attachments that claude.ai stored as extracted text, which applies to some uploads of those types. The Compliance API file content endpoint serves the extracted text for them and cannot supply the file as uploaded.